Before releasing a knitting-pattern explainer built in Java, its developer opened an empty ProGuard config and began listing Claude client classes one at a time. He had been burned before by a shrinker removing code that was reached only through reflection.

That list has already been written for him. The Anthropic Java SDK does use reflection, yet it remains usable with both ProGuard and R8. The reason is that `anthropic-java-core`, the artifact with the core SDK logic, is published with a configuration file containing keep rules, the instructions that tell these tools what to leave intact. Since `anthropic-java` depends on `anthropic-java-core`, his ordinary dependency brings that artifact in.

ProGuard and R8 should detect the published rules and apply them automatically. If that doesn't happen in his build, he can copy the keep rules into his own configuration manually.